**Q: I figured Claude for Government Compliance API keys expire after a while and that I could look mine up again in the portal later. How often do I need to renew, and where do I view it?**

Both assumptions are off. Compliance API keys never expire, so no expiry date forces a renewal. They are also shown only once, at creation, so you cannot view the key again afterward and need to copy it right away.

These rules cover both kinds of key: organization-level keys, created in the organization admin portal, and tenant-level keys, created in the tenant admin portal. Rotation and revocation work the same way for both, and each key is rotated or revoked on the page where it was created.